Transcripts exported from a Ruby tax-prep helper come out empty after an SDK upgrade. Once the developer loosens the filter, the rows return but the speaker column is blank.

Two changes in Ruby SDK v2 (Claude API version `2026-10-21`) explain this. `Anthropic::MessageParam` is now a union of three role classes, so `message.is_a?(Anthropic::MessageParam)` gives `false`. A `when Anthropic::MessageParam` branch still matches, and so does `messages.grep(Anthropic::MessageParam)`.

The blank column has a different cause. An instance built with `.new` carries no `:role` in its `to_h`, and `message[:role]` is `nil`. The method `message.role` continues to return the role.

```ruby
# Before
typed = messages.select { _1.is_a?(Anthropic::MessageParam) }
roles = typed.map { _1[:role] }

# After
typed = messages.grep(Anthropic::MessageParam)
roles = typed.map(&:role)
```